**`left_click_drag`, `left_mouse_down`, `left_mouse_up` and `mouse_move` need coordinates**

All four of these members of the Claude API's browser use tool (`browser_toolset_20260801`) take `CoordinateTarget` positions and do not accept element references. `left_click_drag` presses at `from`, drags to `target` and releases. `left_mouse_down` presses and holds the left button, and `left_mouse_up` lets it go; paired, they make a custom drag. `mouse_move` shifts the pointer to a coordinate. Since the API doesn't check coordinates, your executor should validate them against the viewport.